**My tools only read tickets and build logs. Where would an attacker get in?**

*We're adding async tools on the Claude API, and a teammate keeps raising injection. I don't see the entry point.*

The tickets and logs are the entry point. Tool output can carry text from sources you don't control, including tickets, emails, build logs and fetched pages. Someone able to influence that text might plant instructions that try to redirect Claude, which is called indirect prompt injection. Any tool can be affected, async or not.

Going async adds to the exposure. An async tool's result can appear much later in the conversation than its call, and that gap raises the chance that planted text gets taken for the tool's result. Treat all tool output as untrusted and enforce risky steps in your own code.